Code execution and file creation, the Claude feature that runs code to generate Excel, PowerPoint, Word and PDF files in a conversation, is available to all Claude users. It covers the Free, Pro, Max, Ultra, Team and Enterprise plans, and it works on three surfaces: Claude on the web, Claude Desktop and Claude Mobile.